An instructor at a community college is preparing a first lesson for future medical coders and wants to explain where claims go wrong. The `icd10-cm-skill` in Anthropic's Claude for Healthcare plugin offers a clear framework. It treats turning a clinical note into ICD-10-CM diagnosis codes as two distinct steps. The first is deciding *which* conditions belong on the claim for that encounter. The second is finding the *exact* code for each of them. The skill says both steps cause errors: coders miss claims by listing the wrong conditions, and by coding the right condition at the wrong specificity. The instructor can build one exercise per step. One could show a condition mentioned only as history that wrongly reached the claim. Another could show "acute on chronic systolic heart failure" coded as I50.9 when I50.23 was documented.